A news publisher runs three services on different Claude models: a fact-checker on Claude Opus 5.5, a tagger on Claude Fable 5 and a summarizer on Claude Opus 5. The engineer planning a move to Claude Fable 5.2 wants to know which ones need their reasoning and tool settings reviewed.

Two Messages API rules apply to every Claude Fable 5.2 request. Adaptive thinking is always on, so disabling thinking or setting `budget_tokens` returns a 400 error. Forced tool use (`tool_choice` of type `any` or `tool`) isn't supported.

| Starting model | Breaking rules |
| --- | --- |
| Claude Fable 5.1, Mythos 5.1, Opus 5.6, Opus 5.5 | Neither |
| Claude Fable 5, Mythos 5 | Forced tool use only |
| Claude Opus 5 or earlier Opus | Both |

These two rules leave the fact-checker unaffected. The tagger needs its `tool_choice` checked, and the summarizer needs both `thinking` and `tool_choice` checked.